**Troubleshooting agents in a Keycloak realm for Managed Agents grants**

These entries apply when Keycloak accepts workload authorization grants from a self-hosted Claude Managed Agents deployment on behalf of an MCP server.

*The deployment won't save a new agent that names the MCP server.* This can happen until the deployment's operator has set up their server. Users for existing agents are created first, from IDs and scopes that the operator supplies. New agents get their users after the operator's setup is done.

*You are unsure whether a user is linked correctly.* Open the user's **Identity provider links** tab. **Username** should be the agent ID and **User ID** should be the grant's `sub`. To build the `sub`, take the deployment's issuer URL, swap `https` for `wimse`, and append `/issuers/default/agent/` followed by the agent ID. When the operator has given a tenant ID for the agent, it takes the place of `default`.

*An agent got a token although its user lacks the role.* Keycloak issues a token in that case. Nothing but the MCP server's audience and scope checks rejects it, so confirm with the server's owner that both are in place.

*Every agent receives a particular scope.* Look at the client scope's **Scope** tab, since a scope without an assigned role goes to all agents. Each scope needs its own realm role that includes no other roles and appears in neither the default roles nor any group.

*The client still lists unexpected scopes.* Check page two of the deployment client's **Client scopes** list for `roles` and `web-origins` and delete them. From the original list keep just `basic`, and make sure **Full scope allowed** is off in the dedicated scope.